Comparing certificate dates across three servers, a developer at a seed catalog finds a new date on the original machine and the old date on the two that were added later. All three run the same Docker Compose connector between Claude and the inventory system.

A Claude Enterprise MCP tunnel on Docker Compose renews its server certificate on the first host only, using the daily schedule from setup. Added hosts don't renew, so each new certificate has to be copied to them. An expired server certificate makes requests through the tunnel fail.

The developer copies the renewed certificate to both added hosts, then confirms the date on every host from the install's deployment directory:

```bash
sudo openssl x509 -in data/tls.crt -noout -enddate
```

The copy recurs with each renewal. Renewal on the first host applies to the setup token and "Your own CA" options.